Switching your terminal over to a background session that hasn't finished keeps your current Claude Code conversation around. That conversation is sent to the background while the terminal attaches to the running session, and agent view, reached with `←` on an empty prompt, shows it alongside the others. The command that makes this swap is `/resume`, used from its picker or with a session ID or name. The swap works from v2.1.285 onward. Earlier releases declined and pointed you to `claude attach`, or asked you to stop the session before resuming it.